**What path does Anthropic append to my Inference hooks URL? And can that URL redirect to the real handler?**

Nothing is appended. For Inference hooks, a Claude Enterprise feature, the entire URL your administrator configures is the endpoint, and Anthropic sends its HTTPS `POST` to it. With no fixed suffix, you can pick whichever path suits your server, such as `https://hooks.example.com/claude/verdict`.

Redirects aren't allowed. The configured URL has to be the final destination, and your AI security server (the service that returns allow or deny verdicts) must respond without redirecting. If the handler lives at a different address, have your administrator configure that address directly.